# Decision guide: who can resolve a Claude Tag API refusal?

Several errors from the Claude Tag API (in beta, for Claude Enterprise organizations only) call for help from another person. Read `error.details.error_code` in the response and use it to choose whom to ask.

| Code | Status | Ask |
| --- | --- | --- |
| `organization_level_scoped_api_key_required` | `403` | Your primary owner |
| `claude_tag_credentials_not_enabled` | `403` | An organization owner |
| `runner_pool_restricted` | `400` | An organization owner |
| `claude_tag_writes_not_enabled` | `403` | Your Anthropic account team |
| `remote_sessions_not_enabled` | `403` | Your Anthropic account team |

**Go to the primary owner for a key.** The first code means that you sent something other than an Enterprise Admin API key belonging to the whole organization. Request such a key from the primary owner.

**Go to an organization owner for work done in claude.ai.** You get `claude_tag_credentials_not_enabled` when you try to delete a credential from a Claude Tag Bundle and your organization can't use the credential endpoints. An owner can delete it in claude.ai. You get `runner_pool_restricted` when the `settings.environment_id` in your request would move a channel or workspace onto a restricted runner pool, or off one. An owner makes either move in claude.ai.

**Go to the account team about what the organization can change.** With `claude_tag_writes_not_enabled`, the organization is limited to reading through this API. The code `remote_sessions_not_enabled` names specific operations: the organization isn't enabled to run Claude's sessions in the cloud, which rules out adding repositories or plugins and adding or updating credentials or domain entries. For both codes, ask the account team which changes are open to you.